**A wrong PKCE verifier costs you the code**

Correcting a mismatched `code_verifier` or `redirect_uri` and resending the same authorization code won't work in the Claude Platform OAuth beta, because the mismatch consumes the code. Other conditions bring the identical refusal: a sign-out by the person who approved, a code that is expired or already spent, and a repeat approval of unchanged scopes by a customer whose connection has a refresh token. For each of these, the token endpoint at `https://auth.claude.com/v1/oauth/token` answers the exchange with `invalid_grant`.